QuickBooks in Claude can be used to catch up on neglected bookkeeping. If a business has fallen a few months behind, the user can ask Claude to use the plugin to work through the bank feed and categorize the backlog, match transactions to invoices and bills, and reconcile accounts against bank statements.